To stop old reasoning from adding input tokens to a long conversation on Claude Haiku 5.5, the older thinking blocks have to be removed. The need is new for anyone arriving from Claude Haiku 4.5, which retains thinking only from the most recent turn, whereas Claude Haiku 5.5 retains the thinking of previous turns in context too. The feature that takes the older blocks out is called thinking block clearing.